**Q: Is there anything in the Claude marketplace that pulls in Kalshi or Polymarket data?**

Yes. Lukka Prediction Markets Data MCP is a connector listed in the Claude marketplace, and it brings prediction market intelligence to Claude. Its listing says the data is normalized across several venues and names Kalshi and Polymarket among them, so one connector covers both platforms. A venue here means a platform on which prediction markets are listed. The coverage spans five areas: market discovery, classification, pricing, open interest and volume. The connector comes from Lukka, a digital-asset data company, and the marketplace page offers an "Add to Claude" link for it.